After opting in to server-side refusal fallbacks on the Claude API, a developer might be tempted to delete the code that handles refusals. That code is still needed. The fallback model, for instance `claude-opus-4-8` behind Claude Fable 5.2 (`claude-fable-5-2`), can refuse too, and then no model in the chain has answered. The application detects this outcome on a request with the beta `fallbacks` parameter by finding `stop_reason: "refusal"` on the final response.